To build a catalog of what its brewers and sales reps keep in claude.ai, a craft brewery's developer downloads every item in full and then throws the content away. The catalog needs only descriptive details.

The Compliance API, which Claude Enterprise organizations call with a Compliance Access Key, offers a metadata-only endpoint beside each content endpoint:

| ID came from | Content | Metadata only |
| --- | --- | --- |
| `files`, or a `project_file` attachment | Download file content | Get file metadata |
| `generated_files` | Download a Claude-generated file | Get generated-file metadata |
| `artifacts` (`version_id`) | Download artifact content | Get artifact metadata |
| A `project_doc` attachment | Get project document content | Get project document metadata |

The row is selected by where the ID was found, not by how the ID starts. The catalog job records each ID's origin and calls the right-hand column.